**Q: Which plugins does claude-automation-recommender suggest, and when?**

The claude-automation-recommender skill, part of the claude-code-setup plugin in anthropics/claude-plugins-official, describes plugins as collections of skills that can be installed, and it ties four codebase signals to plugin recommendations. General productivity leads to anthropic-agent-skills, a core skills bundle. Document workflows lead to installing the docx, xlsx and pdf skills. Frontend development leads to the frontend-design plugin. A project that is building AI tools leads to mcp-builder, for MCP development. The skill also refers Claude to its own file `references/plugins-reference.md` for the available plugins.